The `edit` tool refuses to touch a memory file, yet a `bash` command alters it successfully. That mix is expected in one access mode of self-hosted Claude Managed Agents (beta). Custom tools and MCP servers served from the sandbox can likewise modify the local copy, as they run with the worker's permissions. The hosted store stays protected: `write` also refuses, nothing from the directory is uploaded, and the memory store endpoints turn away write requests that use the per-session `secret` (C# and Go: `Secret`). The mode is `read_only`.